**Agent gave a confident but wrong answer**

*My Claude Managed Agents session produced output that ignores the file I asked it to process. I can't tell whether something failed along the way. How do I narrow it down?*

Three checks help in Managed Agents (beta).

Start with the session's events and look for `session.error`, the event type through which a session reports errors.

Next, review tool results, since tool failures often explain unexpected behavior. In the Claude Console's session viewer, the Inspector side panel has a **Tools** tab showing each tool's failures; select a tool to see its calls and jump to one in the transcript.

For future runs, add logging instructions to the system prompt so that the agent summarizes what it did and what it found.